An analyst for a hotel group needs to look at feedback from only one slice of guests, and he does not yet know which fields are available to narrow it down. The Unwrap plugin, listed in the Claude marketplace for searching and analyzing customer feedback, says in its listing that users can "filter by metadata." Three tools in its list have names about segments and filters:

```
search_segments
list_segment_field_values
discover_filter_schema
```

Two of them, `search_segments` and `list_segment_field_values`, name segments, and `discover_filter_schema` names the filter schema. The listing gives no parameters or descriptions for them, so these exact names are what the analyst can confirm on the page at claude.com/marketplace/plugins/unwrap before selecting "Add to Claude."